A summary of Delegation, Description, Discernment, and Diligence in student contexts comes under the title "Introduction and AI Fluency Framework". Putting that 4D framework to work in learning and career planning is the subject of "AI Fluency Framework applications for students". Personal commitments for responsible AI collaboration and maintaining agency are developed in "Conclusion & badge". These three sections, at 2 lessons apiece, make up the Claude Academy course AI Fluency for students.